**I noticed C2PA data in a PNG from Claude's code execution tool. What is in there? Does it include my prompt or our organization's name?**

It includes neither. The data is a Content Credential, a cryptographically signed manifest embedded in the metadata of supported media files that Claude produces in the sandbox and that you download through the Files API on the Claude API. The manifest names Anthropic as the issuer, has a timestamp, and records this action description:

"Claude provided this file at the request of a user and may have created or modified the file contents."

No information about you, your organization, or the request you sent is recorded in it.